**`usage.input_tokens` and binding checks**

`usage.input_tokens` in a beta Messages API response excludes blocks that a binding check removed from the prompt and includes blocks that failed a check but were left in place. The `input_transformations` array, available with `anthropic-beta: thinking-binding-controls-2026-08-01`, tells the two apart. A `thinking_dropped` entry identifies a removed block, which adds nothing to the count. A `thinking_mismatch_allowed` entry identifies a block the model was shown, so its tokens are counted.